Five webhook events in Claude Managed Agents (beta) track the lifecycle of vaults, which are per-user credential collections, and the credentials inside them:

- `vault.archived`: a vault was archived.
- `vault.deleted`: a vault was deleted.
- `vault_credential.archived`: a credential was archived.
- `vault_credential.deleted`: a credential was deleted.
- `vault_credential.refresh_failed`: an `mcp_oauth` credential could not be refreshed.

Subscribing to these webhooks gets you notified when such a change happens. The five are a non-exhaustive selection of the webhooks available.